`client.organization.plugins.shares.list` returns an iterable in the Python SDK that requests more pages as the loop needs them. It calls the shares endpoint of the Claude Enterprise Plugins API, which lists who a member-owned plugin is shared with.

```python
client = anthropic.Anthropic()

for share in client.organization.plugins.shares.list("plugin_01Mr2wP7sU3aJ8vX5cY6nS9t"):
    print(f"plugin_id: {share.plugin_id}")
```

A member-owned plugin that its owner has not shared yields an empty list. Code that reads raw responses instead must treat an empty page as complete only when `next_page` is `null`.